A configuration file on a Linux lab server changed overnight, and Osvaldo wants to know what touched it. He opens the server's file-transfer log, which he has always treated as the history of file activity, and finds no entry. A colleague had Claude working on that server at the time.

The colleague was using a Claude Desktop SSH session, which runs Claude Code on the remote machine. The SSH server's SFTP log misses files that don't go through the server's SFTP service. Examples are files that Claude Code reads and edits directly on the machine, and some files that Claude Desktop reads, saves, and transfers.

To record which files a session reads or writes, Osvaldo should audit file access on the remote machine itself. On Linux, `auditd` is one tool for that.